An investor relations lead at a biotech startup has seen an AI-generated study plan and asks whether she can tell the board that it has regulatory sign-off and is likely to succeed.

The disclaimer of the clinical-trial-protocol-skill (GitHub repository anthropics/life-sciences) rules out both claims. According to that disclaimer, the tool provides a preliminary clinical study protocol based on NIH/FDA guidelines and similar trials. Its output does not constitute an official FDA or IRB determination or approval. It is not medical, legal or regulatory advice, and it is no guarantee of regulatory or clinical success. What she can accurately report is that the company has a preliminary protocol, drawn from those guidelines and comparable trials, that neither the FDA nor an IRB has approved by virtue of its generation.